**Missing or broken frontmatter in plugin files**

Skill, agent, and command files in a Claude Code plugin carry YAML frontmatter, a block enclosed by `---` delimiters. If the block is absent or its YAML is invalid, running `claude plugin validate` on the plugin directory tells you with `No frontmatter block found` or `YAML frontmatter failed to parse: <error>`. Write or correct the block to clear the message. Without the `--strict` flag, `No frontmatter block found` remains a warning and doesn't fail validation.